Every test passes on a mobile developer's laptop, yet the team's shared automated build fails on the same code, and he wonders what kind of bug could behave that way. A sample incident thread in Anthropic's `anthropics/oncall-kit` repository shows one candidate cause. INC-2006, stored at `test-fixtures/corpus/threads/INC-2006.md` and labeled a fictional test fixture, records this finding:

> root cause: hermeticity bug: test read wall-clock, green local red CI.

A hermeticity bug means a test depends on something outside itself, here the wall-clock time. A test like that can pass locally (green) while failing in continuous integration (red). The fictional responder, Mel Ortiz, named this cause after pulling one full failure log and reading it rather than just the summary. The fix was then routed to the test's owner, and a message marked +30m reported metrics back to baseline and resolved the incident.